**Zoom Meeting SDK and Zoom Video SDK Compared**

Zoom offers two SDKs that differ in what they deliver. The `build-zoom-video-sdk-app` skill, part of the partner-built Zoom plugin in Anthropic's knowledge-work-plugins repository, sets them side by side on four points.

| Point | Meeting SDK | Video SDK |
|---|---|---|
| Interface | Default Zoom UI or a custom UI | Fully custom UI that the developer builds |
| What users get | Zoom meetings | Video sessions |
| Branding | Limited customization | Full branding control |
| Feature set | Full Zoom features | Core video features |

In this comparison, the Meeting SDK carries the full set of Zoom features but limits branding, while the Video SDK carries core video features and leaves interface and branding to the developer.

The two SDKs also join in different ways. The Video SDK does not use Meeting IDs or a `join_url`, and it does not use the Meeting SDK join payload fields `meetingNumber` and `passWord`.

A fully custom interface does not have to be written entirely from scratch on the web. The skill lists two UI options for the web Video SDK. The UI Toolkit is the low-code route, made of pre-built React components. The other route is a custom UI that the developer builds using the SDK APIs.

For a team that has read the comparison and still cannot tell which SDK fits its product, the skill's advice is to prefer the plugin's `plan-zoom-product` skill first. `build-zoom-video-sdk-app` itself is background reference for fully custom video-session products running on Zoom's infrastructure.